Having spent an hour going over a distribution agreement with an AI assistant, Piotr, who imports specialty foods, now wants a human lawyer. What he dreads is explaining the whole matter again from the beginning.

In the LegalZoom plugin for Claude, the attorney-assist skill handles this handoff. It connects the user directly to a LegalZoom attorney with full conversation context, so the discussion Piotr has already had goes along with his request. One condition applies: attorney-assist requires a LegalZoom Business Attorney Plan, and the skill verifies plan entitlements as part of its work. With that plan in place, Piotr can review the analysis produced by the plugin's `/review-contract` command and then use attorney-assist to schedule a consultation with a licensed attorney about any flagged issues.